**Direct append and the skill-discovery path**

Direct append and the skill-discovery path are the two ways a skill or instruction file can reach the model while `/claude-api hillclimb` iterates on it against an eval. Appending the file straight into the system prompt isolates one question: is the content good? Loading it through the Claude app's real skill-discovery path adds a second question: does the model find the file and use it? Each setup is valid, and they measure different things. The user decides which one is wanted, and the eval runner has to be set up to match that decision.